A Java job at a marina berth-booking platform finds an empty approval value for two harbours. The platform offers Enterprise Frontier Safeguards (EFS), and its own change history shows that staff removed the eligibility mark from one harbour last week and never touched the other.

The value looks identical in both cases: `programs.efs` on the user profile is `Optional.empty()` in Java. It appears as `null` elsewhere, as `None` in Python and Rust, and as `nil` in Ruby. What separates the cases is whether the platform removed the mark.

For the first harbour, the empty value is the expected result of removing the mark. For the second, the mark was never removed, so this is the "A customer has no status" problem and the team follows that troubleshooting procedure.